"Our refactoring bot finishes only a handful of tickets since we limited reply length to about 16,000 tokens," reports an engineer at a logistics software company that runs Claude Fable 5.2 through the Messages API.

The output cap, the ceiling on tokens written in one turn, is a likely cause. On Anthropic's internal set of repository tasks, run with a plain API agent loop where a capped turn ended the attempt, Claude Fable 5.2 ran at `high` effort, its Messages API default. With a 16,384-token cap it solved roughly 20% of tasks (19.5% and 21.1% in two runs). It solved 77.4% at 64,000 tokens and 78.2% at 128,000, each in a single run. For similar work, the engineer should test a 64,000-token cap first, since nearly all of the measured gain came from that step.